**Scaling reagent volumes with Claude**

Before every experiment, a scientist needs reagent volumes scaled to the number of samples, and an AI can read a protocol and scale it. Instructions for Claude can take the protocol and the sample count, then return each reagent's volume with 10% added on top. Requiring the calculations to be visible makes every line checkable. This example of a well-scoped skill (written instructions Claude opens for matching jobs) is called "bench sheet" in AI Fluency for Scientists (beta), a Claude Academy course.